Sampling is a feature of the Model Context Protocol (MCP) that gives servers a standardized way to request LLM sampling, also called "completions" or "generations", from language models. The request goes through the client. As a result, the server can use AI capabilities without holding any API keys of its own, and the client stays in control of model access, model selection and permissions. Sampling is deprecated as of MCP protocol version `2026-07-28`, so new implementations should not adopt it.